Handling a page refresh in a Zoom Cobrowse SDK session is covered by `examples/auto-reconnection.md` and by the session-recovery part of `concepts/session-lifecycle.md`. Connection trouble has a different reading list: `troubleshooting/common-issues.md`, `troubleshooting/error-codes.md` and the `session_error` event described in `examples/session-events.md`. These files and recommendations belong to the zoom-cobrowse-sdk skill in the Zoom plugin for Claude.